**Q: We'd like marketing and finance to see different Claude Cowork plugins. Can admins control that, and does it work with the groups we already have in SCIM?**

Yes on both counts. Plugins are bundles of skills, connectors, and subagents that users get from the organization's private marketplace, and admins govern that marketplace in the product. You can curate which plugins appear, configure distribution policies, and pre-approve plugins.

For differences between teams, use group-level overrides, which control plugin availability per team. With overrides, a plugin could be offered to the finance group and withheld from marketing. These marketplace controls work with SCIM groups, so your existing ones can serve as the basis.